**Entering text versus pressing keys**

Filling a focused field with literal characters and pressing a shortcut are separate actions for Claude, although both use a `text` parameter. Literal characters go wherever the keyboard focus is, through `type`. For a keystroke such as `"Return"`, or a combination joined with `+` such as `"alt+Tab"`, the input looks like this:

```json
{ "text": "ctrl+s" }
```

The press happens once unless `repeat` is set, which allows values from 1 up to 100. Keystrokes of this kind are handled by `key`, in Claude's computer use toolset `computer_toolset_20260801` on the Claude API.